**Q: Has Anthropic put out any prebuilt agents for finance teams, or do we have to build everything ourselves?**

Yes, there are prebuilt ones. On May 5, 2026, Anthropic announced in the Claude changelog ten ready-to-run agent templates for financial services. An agent template is a working agent that a firm starts from, so the firm does not begin with nothing. Anthropic aimed the ten templates at some of the most time-consuming work in financial services, and it gave building pitchbooks, screening KYC files and closing the books at month-end as examples. The changelog entry is titled "Ten ready-to-run agents for financial services."